Each morning at four, a wholesale bakery's ordering backend goes down for fifteen minutes of maintenance. Agents that plan flour purchases sometimes finish in that window, and the developer assumes that Anthropic holds the notification until the server returns.

Claude Managed Agents webhooks retry only briefly. An event gets up to three attempts per endpoint, separated by jittered exponential backoff of between 5 and 120 seconds. That schedule can cover a short blip but not a quarter of an hour. Once the last attempt fails, the event is dropped: it is not queued, and no signal reports the loss. Some responses get no retry at all, since one that triggers auto-disable, such as a `3xx` redirect to a maintenance page, is never retried.

The bakery should avoid redirecting the webhook URL during maintenance, and should list or fetch its sessions afterwards to pick up anything that changed.